**Hitting max_tokens after raising effort**

*Moved to `high` effort with adaptive thinking. Responses now use up all of `max_tokens` more often. Expected?*

Yes. At `high` effort and the levels above it, `xhigh` and `max`, Claude is more likely to consume the whole `max_tokens` output limit. Adaptive thinking lets Claude choose how long to reason on each request, and effort is the setting for how readily and deeply it does so. At `max`, nothing bounds the length of thinking except `max_tokens`.

Leave room in the output limit when you work at these levels. To see how much went to reasoning, read `usage.output_tokens_details.thinking_tokens` in the Messages API response and compare it with `usage.output_tokens`.